A research pathologist has a growing collection of pathology images in the platform her lab uses, and she already works with Claude for other tasks. She wonders whether Claude can reach those images too, so that she can find them and mark them up.

The Claude marketplace on claude.com lists a plugin for this, called Concentriq LS. It connects Claude to Concentriq LS, and its listing sums up the purpose in one line: "Search, annotate, and get insights on your pathology images." Those three activities match what she wants to do. To set it up, she opens the Concentriq LS page in the marketplace, at claude.com/marketplace/plugins/concentriq-ls, and selects Add to Claude, a link that opens in a new tab.